# Briefing: WhatsApp Business Skills by Automations.app

**What it is.** The Claude marketplace carries a plugin called WhatsApp Business Skills, whose maker is Automations.app. It is meant for people who plan and optimize messaging on WhatsApp Business, and its listing page has an "Add to Claude" link.

**Stated coverage.** The listing claims skills in nine areas: Cloud API readiness, templates, opt-in, customer support, WhatsApp Flows, click-to-WhatsApp ads, ecommerce, reporting and deliverability.

**Three of the included skills, by team interest**

*For engineers.* The Cloud API readiness area corresponds to `whatsapp-cloud-api-readiness`. Five things come under its review: the setup of the WhatsApp Cloud API, permissions, webhook design, status handling and staging readiness.

*For ecommerce staff.* The ecommerce area corresponds to `whatsapp-commerce-journeys`. What it produces are drafts of consent-aware ecommerce workflows for WhatsApp Business. Order updates, support and post-purchase follow-up are the three situations that its description names.

*For analysts.* The reporting area corresponds to `whatsapp-campaign-reporting`. Its subject is WhatsApp Business messaging campaigns, and it analyzes them by drawing on exports, dashboard metrics, conversions and cost data.

**How the three differ.** Each skill is described with its own action. The readiness skill reviews a technical setup, the commerce skill drafts workflows, and the reporting skill analyzes campaigns. An online store that asked about its webhook design, its order-update workflow and its campaign conversions would be raising three separate tasks, matched in that order to `whatsapp-cloud-api-readiness`, `whatsapp-commerce-journeys` and `whatsapp-campaign-reporting`.